Three checks come before triggering compaction yourself from the Claude SDK tool runner (beta). First, the package version: `anthropic` 1.7.0 or later for Python, `@anthropic-ai/sdk` 0.127.0 or later for TypeScript. Second, the beta: `compact-2026-09-04`, not the server-side `compact-2026-01-12`. Third, your model and platform, which must appear under Availability at `https://platform.claude.com/docs/en/build-with-claude/compaction-on-demand`. With all three in place, the call is `compact_before_next_turn()` in Python and `compactBeforeNextTurn()` in TypeScript.